What the skill is and when Claude should use it are the two things an author is asked to supply in the `description` field of a Claude skill, a folder of instructions and resources that Claude loads for specialized tasks. The request is written directly into the placeholder line:

```yaml
description: Replace with description of the skill and when Claude should use it.
```

Just above it, the other frontmatter field carries a stand-in value:

```yaml
name: template-skill
```

Both lines come from `template/SKILL.md`, the starter template in Anthropic's GitHub repository anthropics/skills.